Two of your customers need two separate user profiles if either is to get zero data retention (ZDR) on Claude, because eligibility established for one doesn't extend to the other. What carries it is the eligibility mark on the checked customer's profile, whose ID then accompanies every request made for them. The mark also works as a declaration to Anthropic that you determined eligibility according to your terms and keep any records they call for, which Anthropic might audit.